A customer-managed encryption key (CMEK) on Claude Platform continues to protect an organization's retained content, but it does not govern content that Anthropic preserves. In the rare case that specific content is kept beyond the standard retention window, Anthropic re-encrypts it outside the customer's key, which lets the investigation continue independent of that key. Access Transparency writes a `cmek_preserve` event to the Compliance API Activity Feed as the record of this key movement. All other retained content remains under the customer's key.